**Uneven reasoning across an agent's tool calls**

A film festival's scheduling agent calls tools to check screen availability and director travel dates. Reading its traces, the developer notices that one run reasons before the first lookup, another reasons only after the third result reveals a clash, and a third never reasons. She suspects that her loop drops something.

This pattern is expected with adaptive thinking on the Claude API, enabled by `thinking={"type": "adaptive"}` on a supported model such as `claude-opus-5-6`. A tool loop is a series of requests, each sending tool results back, and adaptive thinking starts over on every one. Claude can therefore think ahead of the first tool call, following any tool result, or at no point in the loop.

Her loop and her trace viewer should treat a thinking block as optional at each step and handle responses that have one and responses that don't.